A member of an Enterprise organization may belong to several groups, each with its own Claude Code server-managed settings. Such a member ends up with exactly one configuration, taken in full from whichever of their groups ranks highest in the order that the organization has set. No combining of configurations takes place. This ranking rule is how group-based Claude Code settings decide what each member receives.